**Q: We install Claude Code plugins from npm on machines with npm 6, through our own wrapper script around `npm`. Will that still work?**

Not on npm 6. Claude Code 2.1.354 (December 21, 2026) changed plugins installed from npm to need npm 7 or later, so those machines need a newer npm.

Your wrapper has requirements too. A wrapper around `npm` has to do two things: pass on the `NODE_OPTIONS` environment variable, and stay in the same folder. Review the script for anything that clears the environment or changes directory before calling the real `npm`, since either would break one of those conditions.